An internal admin tool at a furniture retailer sorts API failures by their error code. While verifying a Google Cloud Storage bucket, it logs "unknown failure" for a 400 response, because the code field it reads is missing.

The tool is calling the Admin API's activate request, which asks Anthropic to check an External Storage. That object is Anthropic's record of your bucket for customer-owned storage, part of Enterprise Frontier Safeguards (in beta). A 400 error with no `error.details.error_code` is a defined outcome of this request: it's what comes back when Anthropic refuses the bucket's region, project number, or bucket name. The error's `message` says what to do, so the tool should display that text.

A failed setup check looks different. It's also a 400, but its `error.details.error_code` is `storage_verification_failed`.